# Decision guide: returning data from a Claude Agent SDK custom tool

The right return format depends on what the tool produces, which SDK language it uses, and who needs to read the data.

**Is the output a generated file or an external record?** Return a `resource` block in the `content` array. It gives the item a URI as its identity and carries the content itself in `text` or, in TypeScript only, `blob`.

**Is the output a set of exact values?** That is the job of `structuredContent`, an optional JSON object on the result, and the path to it differs by language.

| Situation | Approach |
| :- | :- |
| TypeScript `tool()` handler | Set `structuredContent` on the returned result |
| Python `@tool` handler, only Claude needs the JSON | Return a text block containing the JSON |
| Python application must read structured data from `tool_use_result` | Return `structuredContent` from a standalone or in-process server |

**Which Python server?** A standalone server is an MCP server that runs separately and that the application connects to. The in-process alternative is an `mcp.server.Server` object passed in an `McpSdkServerConfig`, available with Python Agent SDK 0.2.140 or later.

**Does Claude still need the text blocks?** Consider this before choosing `structuredContent`. For a successful TypeScript `tool()` call with a non-empty object, Claude gets the JSON rather than the text blocks, along with any image and resource blocks. For a successful call to either Python server type, a non-empty object likewise replaces any text blocks in `content`. Wording that Claude must read should therefore live inside the JSON object.